Ana is starting a new MCP server and has found an old sample project with separate SSE and POST endpoints. It runs, so she is tempted to copy its design.

That sample uses the HTTP+SSE transport of Model Context Protocol (MCP) version 2024-11-05, and a new project SHOULD NOT adopt it. The transport has been deprecated since protocol version `2025-03-26`. It is classified as Deprecated under the feature lifecycle policy (SEP-2596) and is eligible for removal in a future revision. The fitting choice is Streamable HTTP, introduced in `2025-03-26` as its replacement. In revision 2026-07-28, the server exposes a single MCP endpoint that accepts POST, such as `https://example.com/mcp`. Whoever still maintains the old sample falls under the other half of the rule: existing implementations SHOULD migrate to Streamable HTTP.